The platform team at an online grocery retailer already calls Claude from its recipe-suggestion service. When a developer there starts automating Claude's setup in the company's Slack, he creates a fresh key in the Claude Console, as he always has, and it doesn't work.

The Claude Tag API, a beta API that manages Claude Tag in Slack for Claude Enterprise organizations only, doesn't accept a key created in the Claude Console. It takes an Enterprise Admin API key, and the organization's primary owner is the person who creates it. The owner does so in claude.ai at **Organization settings > API**, the API settings page at https://claude.ai/admin-settings/api-access.

The developer's next step is to ask the primary owner for such a key, with the `read:claude_tag` scope, the `write:claude_tag` scope, or both, depending on what his automation does.